**Why session event requests appear twice in a trace**

A Claude Managed Agents trace can show the same span name on two rows, one indented under the other. This happens when OpenTelemetry tracing is on for both the Anthropic SDK and the Claude API: the outer row is the SDK's CLIENT span, and its child is the API's SERVER span. When the SDK's session tool runner streams or lists the session's events, the names are `anthropic.sessions.events.stream` and `anthropic.sessions.events.list`. Sending a user message or tool result through `sessions.events.send` is named `anthropic.sessions.events.send`.